Dana leads a support team at a scheduling software company. A customer's problem has outgrown what her agents can fix, and the details are scattered across tickets and chat threads. She needs one document that another team can act on.

The customer-escalation skill produces that document. It belongs to the customer-support plugin in Anthropic's GitHub repository anthropics/knowledge-work-plugins, and it packages a support issue into a structured escalation brief for engineering, product, or leadership. The skill does four jobs along the way: it gathers context, structures reproduction steps, assesses business impact, and identifies the right escalation target.

Dana installs the plugin, which is designed primarily for Cowork and also works in Claude Code:

```
claude plugin marketplace add anthropics/knowledge-work-plugins
claude plugin install customer-support@knowledge-work-plugins
```

She then runs `/customer-escalation` followed by a description of the issue.